A technical writer's Python agent updates a folder of manuals, and she added a function that checks target paths before files change. Her debug output shows the function running before every tool call, including shell commands that it has no interest in.

She registered a Claude Agent SDK hook, a callback that runs on an agent event, without a pattern. With no matcher, callbacks run for every occurrence of the event, which for `PreToolUse` means every tool call request. Hooks should use a `matcher` pattern to target specific tools whenever possible. For tool hooks the pattern is tested against the tool name, so `"Write|Edit"` limits her `check_path` callback to Write and Edit calls:

```python
options = ClaudeAgentOptions(
    hooks={
        "PreToolUse": [HookMatcher(matcher="Write|Edit", hooks=[check_path])]
    }
)
```

With this in place the SDK does the filtering, and `check_path` no longer runs for other tools.